`oauth.additionalRedirectReferrerHosts` is a string in a Claude Desktop on 3P `managedMcpServers` entry. It lists hostnames, separated by spaces, that the app also accepts as the referrer of the OAuth sign-in callback, in addition to the host of the authorization URL. When the app rejects a callback because of its referrer, the app log names the rejected host, and that hostname is the one to add.

```json
"oauth": {
  "clientId": "<client-id>",
  "additionalRedirectReferrerHosts": "login.example.com sso.example.com"
}
```